**Upgrade PgBouncer first, then Managed Agents 0.20.0?**

*Our self-hosted Claude Managed Agents servers reach the database through PgBouncer in transaction mode. I heard 0.20.0 wants a newer PgBouncer, so I plan to bump the pooler to 1.26 first and upgrade the servers afterward. Right order?*

That order has a trap. Release 0.20.0 does require PgBouncer 1.26 or later in transaction mode, because otherwise agents' sessions can end permanently. But the old release can stall behind 1.26 or later, so bumping the pooler first puts your running servers at risk.

Get out of transaction mode before the upgrade, either with a direct database connection or with PgBouncer's session mode. Once you're certain that you're keeping 0.20.0, you can go back to transaction mode on PgBouncer 1.26 or later. Azure's built-in PgBouncer is covered by all of this too.